The Nakama is the name of the agent fleet that Shahboz Ibragimov, a business development representative on Anthropic's Japan team, runs on Claude Managed Agents. The word means "the crew," or more literally the companions you work with. As he described it in October 2026, the fleet has five scheduled agents, Furiwake, Sabaki, Henji, Shoudan and Nokori, and a coordinator as a sixth. Each has one clear job, because a single responsibility keeps an agent easy to reason about and track, especially when something is off. The names are Japanese because the agents mostly work in Japanese.